When a hotel guest gets upgraded to a suite mid-stay, the concierge chat app rewrites its system prompt to list the new perks. The next request pays to reprocess three days of conversation.

The Claude API renders a prompt as tools, then system, then messages, and its prompt cache is a prefix match. Editing the top-level system prompt invalidates the system cache and every cached message after it; only the tools cache survives.

The app should leave the original system prompt untouched and append the update to `messages` as a mid-conversation system message:

```json
{"role": "system", "content": "The guest is now in a suite. Lounge access and late checkout apply."}
```

The new text sits after the cached prefix, so earlier turns are still cache reads. No beta header is required. It works on Claude Opus 4.8, 5, 5.5 and 5.6, Fable 5, 5.1 and 5.2, Mythos 5, 5.1 and 5.2, Sonnet 5.5 and 5.6, and Haiku 5.5.